Before bringing Claude into Slack, an organization on a Team or Enterprise plan should have a public channel ready for it to join, either one that already exists or a new one made for the pilot. A minimum of one public channel has to be selected on the launch step of Claude Tag setup. That is the step where Claude is added to channels and Claude Tag is switched on.